`client.organization.plugins.shares.list` is the method in the Anthropic Python SDK that lists the shares of one organization plugin. Its first argument is `plugin_id`, which identifies the plugin, and any further parameters follow as keyword arguments (`**params`). The call sends GET /v1/organizations/plugins/{plugin_id}/shares. What comes back is a `SyncPageCursor[PluginShare]`, a page type whose items are `PluginShare` objects. In the example, `client` is the SDK client.

```python
shares = client.organization.plugins.shares.list(plugin_id)
# returns SyncPageCursor[PluginShare]
```